**Porting an SDK script to cURL: what goes missing?**

*Our Python script that reads Claude Enterprise members never mentions headers. I'm rewriting it as raw HTTP calls to the Admin API, and I assume the key alone is enough.*

The key alone is not enough: every request must also carry the `anthropic-version` header. Your script never showed it because the SDK adds it. With the Admin API key in the `ANTHROPIC_API_KEY` environment variable, the SDK and the `ant` CLI send both the key and the version header, which is why this Python line needs no arguments:

```python
client = anthropic.Anthropic()
```

In cURL you supply both yourself: the key goes in `x-api-key`, alongside `anthropic-version`. A Claude Enterprise organization needs an Enterprise Admin API key with the scope that matches the request.